**Authenticating the MCP servers of every agent in a session**

When several agents in one Claude Managed Agents (beta) session declare different MCP servers, each of those servers needs a vault credential to authenticate, including servers that only a subagent uses. Credentials are scoped to the whole session and reach the lead agent's thread and each subagent's thread alike. They are supplied when the session is created, through the `vault_ids` parameter, shown here with the Python SDK and an existing `vault`:

```python
session = client.beta.sessions.create(
    agent=lead_agent.id,
    environment_id=environment.id,
    vault_ids=[vault.id],
)
```